An account manager at a small agency, Priya has a finished review of a client's Facebook and Instagram advertising, with a long list of findings. Before Monday's meeting she must decide what comes first, who handles each item and when to look again.

Facebook Ads Optimizer - Automations.app, a plugin in the Claude marketplace, includes a skill for this step, named `facebook-ads-action-plan`. Its listing describes it as turning a Meta Ads audit into a prioritized, review-only action plan. The plan carries four elements: evidence, decision thresholds, owners and next checks.

Those elements match Priya's questions. The ordering shows what comes first, the owners show who is responsible, the next checks show what to look at again, and the evidence and thresholds support each decision. The starting input is her existing audit. Since the plan is review-only, it is something for her team and client to read and judge.